A restaurant owner has just allowed her head chef to text the assistant running on the office Mac. She wonders whether she has to restart anything before his messages get through.

With the iMessage channel plugin for Claude Code, she does not. All access state lives in one file:

```
~/.claude/channels/imessage/access.json
```

The `/imessage:access` skill commands edit this file, and the plugin's server reads it again on every inbound message. A change therefore takes effect without a restart, and the chef's next text is checked against the updated list.

One setting changes this. With `IMESSAGE_ACCESS_MODE=static` set, the plugin pins its configuration to what was on disk at boot. If the owner's Mac runs in that mode, the server keeps using the boot-time contents of `access.json`, so her edit would not apply to the running server.